Wei tested Claude Desktop on his own laptop by typing the connection settings by hand. It worked, and now his manager at the engineering consultancy wants the app on the whole office's machines. His plan so far is to walk from desk to desk and repeat the typing.

His setup is Claude Desktop on 3P, the desktop app configured for third-party inference, with the provider Claude Models on Google Cloud (Anthropic managed), which is the Claude API operated by Anthropic and billed through Google Cloud. That provider can be configured in four places:

- in the app, through **Developer > Configure Third-Party Inference…**
- with MDM (mobile device management)
- with a bootstrap server
- in the Enterprise Admin Console

The in-app window is the route he already used. Since the consultancy manages its laptops with MDM, Wei configures the provider that way. Each device needs Claude Desktop 19.9903.0 or later.